**Q: If I pick an older, established model like `claude-sonnet-4-6`, does the Apple integration count as stable rather than beta?**

Model choice makes no difference. Apple Foundation Models support, delivered by the Claude for Foundation Models Swift package, is in beta on every model, from `claude-sonnet-4-6` and `claude-haiku-4-5-20251001` to `claude-opus-5-6`. It is offered on the Claude API through the Messages API, where the status is Beta for all models. The package targets Apple's server-side language model API from the OS 27 betas, so it requires iOS 27, macOS 27, visionOS 27 or watchOS 27 plus Xcode 27, all in beta, and its APIs might change during the beta.